Last quarter, a support engineer named Kofi saw his team retire one of its Anthropic tunnels. Now a teammate is asking when that happened, and the tunnel is missing from the list that Kofi's Terraform configuration prints.

It is missing because of a default. In the Anthropic Terraform provider (public beta), the `anthropic_beta_tunnels` data source has a Boolean argument, `include_archived`, that decides whether archived tunnels appear in the results. It defaults to false, so archived tunnels are left out unless it is set to true.

```hcl
data "anthropic_beta_tunnels" "with_archived" {
  include_archived = true
}
```

With that setting, archived tunnels show up in `items` alongside the others, and Kofi can read the tunnel's `archived_at` value to answer the question.